**Questions and answers: blocking sandbox writes to bracketed directories in Claude Code**

*My project is writable in Claude Code's sandbox. Can I block writes to just `app/[slug]`?*
Yes. `sandbox.filesystem.denyWrite` blocks sandboxed commands from writing to specific paths, including those inside an otherwise writable directory. It takes an array of path strings with the sandbox path prefixes, is unset by default, fits in any settings file, and is merged across every settings scope the session loads. In `.claude/settings.json`, `./` resolves to the project root:

```json
{
  "sandbox": {
    "filesystem": {
      "denyWrite": ["./app/[slug]", "./app/[user-id]"]
    }
  }
}
```

*How do I spell the name, and should I add `/**`?*
Type the directory's real name, brackets included, and omit the trailing `/**`. The entry already covers the directory's whole contents.

*What if the directory hasn't been created?*
It has to exist when the sandboxed command starts. That condition applies on macOS as well as on Linux and WSL2.

*Could `./app/[slug]` match anything else?*
On macOS it can, in every list: the brackets double as a pattern for one-character names drawn from `slug`, such as `app/s` or `app/g`. Linux and WSL2 apply that pattern in `denyRead` and `allowRead`. The extra matches become reachable when the entry is in `allowRead`, or in `allowWrite` on macOS, so rename any that sandboxed commands shouldn't reach.

*Does `./app/[user-id]` behave the same way?*
No. In `[user-id]` the hyphen sits between `r` and `i`, and in `[post-id]` between `t` and `i`. The left character sorts after the right one in both, so such an entry covers only the directory with exactly that name, whichever list and platform you use.